Deciding whether an external plugin's pinned `sha` in `marketplace.json` is out of date takes a reference commit to compare against. There are two possible references. Most entries use the upstream HEAD, as reported by `git ls-remote <url> HEAD`. Entries that a `tracking-config` file marks as `releases-only` use the commit of their latest published GitHub release instead. This comparison is the first step of `bump-plugin-shas`, the SHA-refresh action in the anthropics/claude-plugins-community repository.